**Reply to a new teammate about extending our Python worker**

Hi Tomas,

You asked how to give our self-hosted Claude Managed Agents environment a ticket-lookup tool and access to `/srv/handbook`. Here is the order I would take.

First, the tool. `ant beta:worker poll` cannot host it: the CLI worker has `bash`, `read`, `write`, `edit`, `glob` and `grep`, and that set is fixed. Custom tools belong in the SDK worker. Use `AgentToolContext(workdir=, client=, session_id=)` with `beta_agent_toolset(env)` (TypeScript calls it `betaAgentToolset(env)`), and pass the resulting tools to the lower-level `tool_runner()`. That route lets you add tools or replace them.

Second, if you plan to set `auto` or `always_ask` on the ticket tool, upgrade the SDK that serves the tool beforehand. The upgrade comes first and the setting second.

Third, the handbook. Older snippets in our wiki pass `unrestricted_paths`. That option is no longer accepted and passing it raises. Put `/srv/handbook` in `allowed_roots`, which extends the five file tools past the working directory. To have `write` and `edit` refuse paths there, also list it in `read_only_roots`. You may see the same options written as `allowedRoots` / `AllowedRoots` and `readOnlyRoots` / `ReadOnlyRoots`. Don't be confused by `--unrestricted-paths` in `ant beta:worker poll --help`: the CLI still lists that flag, while the SDK option is gone.

One caution. Those lists bind `read`, `write`, `edit`, `glob` and `grep` and nothing else. `bash` is not constrained by them, so marking the handbook read-only there does not stop a shell command from modifying it.

Anke